A freelance developer named Tomás handles code in three states during a normal week. On Monday he has edits he hasn't committed, by Wednesday he has a feature branch nearly ready to merge, and on Friday a client emails him a patch file. He wonders whether one tool can check all three.

The Optibot Code Review plugin for Claude Code supports three review modes that match these cases:

- reviewing uncommitted local changes;
- comparing the working branch against a base branch, such as main;
- analyzing standalone diff or patch files, which record a set of code changes.

Tomás asks Claude for each one in ordinary words. For Monday's edits he says "review my changes with optibot", for the branch "use optibot to compare my branch against main", and for the client's patch "run optibot review on this diff file".